A developer who wants Claude Code linked to their IDE from the moment it launches can request that on the command line. Automatic connection on startup depends on how many valid IDEs are available, and it takes place if the count is exactly one. The CLI flag that asks for this behavior is `--ide`:

```bash
claude --ide
```